**Decision guide: should this workflow use programmatic tool calling?**

Programmatic tool calling is the Claude Platform feature in which Claude writes code that calls your tools inside a code execution container, avoiding a model round trip per call. Work through these questions before adopting it.

*Does the workload have a shape that benefits?* Three kinds stand out:

- Large data processing, where tool results should be filtered or aggregated before they reach Claude's context.
- Multistep workflows, where tools are called serially or in a loop and skipping the sampling of Claude between calls saves tokens and latency.
- Conditional logic, where the next action depends on an intermediate tool result.

*Is there evidence for search-style agents?* On agentic search benchmarks including BrowseComp and DeepSearchQA, layering the feature over basic search tools cut input tokens by 24 percent and lifted performance by an average of 11 percent.

*Where will the application run?* The feature has stable status on four platforms: the Claude API, Claude Platform on AWS, Claude Models on Google Cloud (Anthropic managed), and Microsoft Foundry (hosted on Anthropic).

*How is data retained?* Programmatic tool calling is not eligible for zero data retention (ZDR). It is built on code execution containers, and their data is retained for up to 30 days.

*Does the chosen model support it?* Query the Models API and read the model's `capabilities.code_execution.supported` value before sending a request. Acceptance of the tool version proves nothing here: Claude Haiku 4.5 accepts `code_execution_20260120` and later versions, yet it has no support for programmatic tool calling.